**Q: Several Code Review comments claimed a function did something it doesn't, apparently guessing from its name. Can I cut down on wrong findings like that?**

You can require evidence before that class of finding gets posted. Add the requirement to `REVIEW.md`, the review-only instruction file that Claude Code's Code Review reads from your repository root:

```markdown
## Require evidence

Behavior claims need a `file:line` citation in the source, not an
inference from naming.
```

Both the agents that find issues and the agents that verify them receive the contents of `REVIEW.md`. Name whichever class of finding keeps turning out wrong, and say what evidence it needs. Some `REVIEW.md` instructions need the root file on a protected default branch, so protect that branch after merging.